**`output_tokens_details` during streaming**

`output_tokens_details`, the billed-output breakdown on the `Usage` type of the Claude Agent SDK for TypeScript (v0.3.228 or later), has no real count on streamed assistant messages. There it is a `message_start` placeholder, just as `output_tokens` is. Read it from the result message's `usage` instead. On that result message, its `thinking_tokens` field reads `0` if the model or provider reports no breakdown.

```typescript
// Pass the result message's usage, not a streamed assistant message's
function thinkingCount(resultUsage: NonNullableUsage): number {
  return resultUsage.output_tokens_details.thinking_tokens;
}
```